**Q: Default model for seat-based Enterprise in Claude Code 2.1.251?**

Opus 5. Claude Code 2.1.251 changed the default model for seat-based Enterprise subscriptions to Opus 5, which brought those subscriptions in line with other premium plans. The change names seat-based Enterprise subscriptions specifically, and it concerns the default model.

This describes version 2.1.251, and the default did not stay there. By Claude Code 2.1.354, which added Opus 5.6 and Sonnet 5.6, the changelog said that on Enterprise plans those two models are off at first, an admin can turn them on, and "the default stays on Opus 5.5 for now".